**Q: I figured a Spring.new user has to tell Claude each thing to fetch and each component to build. Is that how it works?**

No. Anthropic's customer story says Claude operates autonomously throughout Spring.new's application-building process, whether it is gathering data, examining files, or building components based on user needs. Spring.new is a platform where business teams create custom applications without coding expertise, and it runs Claude on Google Cloud's Vertex AI. The user's part is to describe the application in a natural language prompt and to refine it the same way afterward. The story does not say which Claude model version performs this work.